**Agent tokens: short-lived and signed**

An agent token has two defining properties: it's signed, and it's short-lived. A self-hosted Claude Managed Agents server can send one along with the MCP calls that an agent makes, and the system on the receiving end uses it to verify which agent is calling. Agent tokens are an optional feature, and they belong to the set that only a self-hosted server has.